On Claude Platform on AWS, fifteen models allow token spending to be raised or lowered, and the set is identical for Managed Agents and the Messages API. It spans seven Opus versions (Claude Opus 5.6, 5.5, 5, 4.8, 4.7, 4.6, 4.5), four Sonnet versions (Claude Sonnet 5.6, 5.5, 5, 4.6), three Fable versions (Claude Fable 5.2, 5.1, 5) and Claude Haiku 5.5, while the Claude Mythos family is not listed. The feature is effort: `output_config.effort` on a Messages API request, or `effort` on an agent's model object.